**Q: If my Agent Skill already has sample commit messages, is spelling out the format redundant?**

Anthropic's sample commit-message Skill does both. It shows three input/output pairs, whose summary lines are `feat(auth): implement JWT-based authentication`, `fix(reports): correct date formatting in timezone conversion` and `chore: update dependencies and refactor error handling`. The third has a bulleted body, and the written rule follows it as the closing line:

````markdown
**Example 3:**
Input: Updated dependencies and refactored error handling
Output:
```
chore: update dependencies and refactor error handling

- Upgrade lodash to 4.17.21
- Standardize error response format across endpoints
```

Follow this style: type(scope): brief description, then detailed explanation.
````

The pairs show Claude the style and level of detail across a feature, a fix and a chore, and the final sentence names the convention in a single line.